**`ANTHROPIC_DEFAULT_FABLE_MODEL` in Claude Code**

`ANTHROPIC_DEFAULT_FABLE_MODEL` is a Claude Code environment variable with two roles. It sets the model ID that the `fable` alias resolves to. It is also the ID that Claude Code recognizes as a Fable model for automatic model fallback on third-party providers. Substitute the ID you want for the placeholder:

```bash
export ANTHROPIC_DEFAULT_FABLE_MODEL="<model-id>"
claude
```